**Listing analytics for chat app projects in TypeScript**

Project analytics for the chat app are nested more deeply than other organization analytics such as users or skills: the endpoint is GET /v1/organizations/analytics/apps/chat/projects, and the result type is `AnalyticsProjectActivitiesPageCursor`. To reach it from the Anthropic TypeScript SDK, go through `apps` and `chat` before `projects`, which gives `client.organization.analytics.apps.chat.projects.list`.

```ts
// GET /v1/organizations/analytics/apps/chat/projects
client.organization.analytics.apps.chat.projects.list({ ...params })
```